Planning to rely on daily reviews of agent sessions, email alerts about high-risk behavior, or automatic pausing on a self-hosted Claude Managed Agents server? Confirm first that your server supports them. Not every server is able to run risk detection, the feature that provides these capabilities, so look up its availability details.